A running Claude Desktop 3P session can be interrupted by an administrator's change even though the user has not yet relaunched the app. Two edits can cause this: taking a workspace folder away and switching one to read-only, since both begin to take effect ahead of the relaunch. Certain edits to the allowed and blocked plugin MCP servers also take hold early. Administrators make all of these changes in the Enterprise Admin Console, which Anthropic hosts.